The `performance-insights` skill in Anthropic's anthropics/commerce-agents repository explains how the merchant agent reports pace against a comparable, meaning the last run of the same thing or peers at the same point in the cycle. The agent fetches the comparable as its own `query_metrics` series, names it, says why it is comparable, and states the gap at the same point in the cycle instead of the two totals. If the data holds no comparable, as with a first run or first season, the agent says so, gives the pace on its own terms, and offers the nearest substitute in the data, labeled as a substitute.